**Cases x reps and the other opening items**

Cases x reps (the number of eval cases and the repeated runs of each) is one of the items at the top of a hand-written page in the `claude-api` skill's eval and hillclimb tooling. Beside it go the flow, the grader and the model, limited to whichever of these exist so far. The build time follows, with one plain sentence on what the page shows. Long material anywhere on the page starts out collapsed.